Two engineers on a beekeeping advice app disagree. The app runs on Claude Opus 4.8, and one of them wants past reasoning wiped after every answer to keep conversations lean. The other wants to leave it alone.

Claude Opus 4.8 keeps thinking blocks from all earlier turns by default, and the trade-off on the Claude API is specific. Keeping the blocks allows prompt cache hits across a conversation and has no negative effect on model performance. The price is that the blocks use more of the context window, and kept thinking from earlier turns is billed as input.

If the app's chats fit comfortably in the window, leaving the default in place preserves the cache hits. If space runs short, thinking block clearing changes the default, with cached messages missing from a cleared block onward.